**Try again** is what Claude Desktop on third-party (3P) sends in a local Code session once a lost connection to the model inference host comes back. After the session loses that connection, the app sends the inference host `HEAD` requests. These requests carry no API key, no token, and no conversation content. When the host answers, Claude Desktop sends **Try again** in the session, and it does so up to three times.